**Is activating an EFS bucket asynchronous? I was about to build a job queue around it in Python.**

The checks run during the request itself, so the result comes back in the response. For Enterprise Frontier Safeguards (EFS, in beta) customer-owned storage on Amazon S3, pass the ID of the External Storage, which is Anthropic's record of your bucket. The request has no body.

```python
client = anthropic.Anthropic()

storage = client.beta.organization.external_storage.activate(
    "estrg_01SDCCSbTxrXDpWc1phhtcfK"
)

print(f"status: {storage.status.type}")
```

`storage.status.type` holds the status, which is `available` when the bucket, its KMS key, and the roles all pass.

One failure looks different from coded errors. When Anthropic refuses the bucket's AWS account ID, bucket name, or region, you get a 400 error with no `error.details.error_code`. Read its `message`, which says what to do.